Each time backend developer Yuki rejects a command in Claude Code, the whole turn halts and she has to explain herself in a new message. That happens because selecting **No** with no comment, on a prompt from the main conversation, makes Claude Code stop the turn.

Adding a comment changes the outcome. She can move to **No**, press `Tab` to open the comment field (available on most prompts, though not WebFetch or browser ones), type something like "use the dev database instead," and press `Enter`. Claude Code passes the comment to Claude as the reason for the denial, and Claude keeps working.

A comment on **Yes** is delivered at a different point: Claude Code first runs the action, then sends her comment to Claude after the result.